An operations manager finds that the routing and the closed-job actuals give different times for the same milling operation. His plant never decided how big a gap deserves attention.

The quote-build skill in Claude for Manufacturing addresses this through its hours ladder, which ranks sources of time per operation: routing, closed-job actuals, geometry-derived hours, then first principles. Where two rungs exist, the variance is computed in code. It is flagged, with its drivers named, when it is above the threshold in the Plant context, the plant's configuration block.

Because this plant has set none, the threshold is 15%, printed word for word as "default threshold, not plant-set". The manager can see from that label that the figure is not his plant's own. Every hour, range and variance also goes to the figures block, where the skill records computed numbers.